Humanity's Last Exam (HLE) is a set of expert-written questions graded against exact reference answers. On it, Anthropic gave a single Claude Opus 5.5 agent at `medium` effort on the Claude API a sentence saying time matters and an elapsed-time clock. The typical question took 14% less time at 9% lower cost. With Claude Opus 5 as judge, the score showed no clear change (0.9 points lower). With Claude Opus 4.6 as a second grader, it was 1.9 points lower.